A junior developer, Tomás, has two identifiers copied from a log: one starts with `memstore_` and the other with `mem_`. He needs to fetch a saved agent note on Amazon Bedrock and cannot remember which value goes in which slot of the URL.

The prefixes settle it. The Claude API's Retrieve a Memory endpoint on Amazon Bedrock has two path parameters, both strings. `memory_store_id` names the memory store that holds the document and looks like `memstore_...`. `memory_id` names the individual memory, a text document inside that store, and looks like `mem_...`. The store ID comes first in the path, and the memory ID comes last:

```
GET /anthropic/v1/memory_stores/{memory_store_id}/memories/{memory_id}
```

Tomás places his `memstore_...` value after `/memory_stores/` and his `mem_...` value after `/memories/`. The example request for this endpoint also sends `anthropic-beta: managed-agents-2026-04-01`.